**Setting up the StockPilot workshop and I keep hitting errors: "not deployed," a missing CSV, an auth failure. What am I missing?**

Each of those three has a set fix in the StockPilot workshop, which lives in the agent-decomposition folder of anthropics/cwc-workshops. The message `error: agent 'starter' not deployed` means the starter agent hasn't been deployed to Claude Managed Agents yet, so run `uv run deploy starter` first. `FileNotFoundError: data/products.csv` means the data needs generating, which `uv run seed` does. `anthropic.AuthenticationError` means `ANTHROPIC_API_KEY` is not set in your `.env` file, so add the key there.

```bash
uv run seed
uv run deploy starter
```